"When does my 90-day warranty expire?" leaves out the one detail needed for an answer, which is the date the warranty was obtained. In the datetime agent example from the Claude Academy course on Claude with Google Cloud's Vertex AI, Claude notices the gap and puts that question to the user first. Once it has the start date, it works out the expiration by calling the tool that adds time to a date, `add_duration_to_datetime`. The exchange shows a Claude agent recognizing that it needs more information.